A financial analyst learning to script wants to send one query over HTTP and is unsure what she has to include and what she can skip.

For `POST /api/v2/statements` in the Snowflake SQL API v2, the snowflake-api reference in Anthropic's claude-tag-plugins repository marks `statement` as required. It holds one SQL statement, or `;`-separated statements with `MULTI_STATEMENT_COUNT`.

```json
{
  "statement": "SELECT ...",
  "timeout": 45,
  "database": "MY_DB",
  "schema": "PUBLIC",
  "warehouse": "MY_WH",
  "role": "ANALYST",
  "bindings": { "1": {"type": "TEXT", "value": "abc"} },
  "parameters": { "TIMEZONE": "UTC", "QUERY_TAG": "sql-api", "MULTI_STATEMENT_COUNT": "1" }
}
```

`timeout` is in seconds. `bindings` is a 1-indexed, string-keyed map of `{type, value}`, and `parameters` holds session parameters whose values are all strings. `database`, `schema`, `warehouse` and `role` set the session context and fall back to the user's defaults. They are case-sensitive only if the object was created with a quoted lowercase name.